Validation in Canopy's project handlers relies on the shared API contract: they import `CreateProjectSchema` from the `@canopy/shared` package and call `.parse()` on it. Other handler modules cover issues (create, read, update, delete and bulk update), sprints (a state machine for create, start and complete), boards, comments and search. Dispatch to these modules comes from a Lambda router in `index.ts`, while `db.ts` supplies DynamoDB client helpers. This backend work is Phase 2b of `prompts/canopy/BUILD_PLAN.md`, the Canopy build plan from Anthropic's archived re:Invent 2025 demo repository.